Minutes after installing a legal plugin, a solo practitioner describes a lookalike logo and expects an analysis, though she has skipped all setup. With the `infringement-triage` skill from the ip-legal plugin in Anthropic's claude-for-legal repository, what happens next depends on her practice profile, the file at `~/.claude/plugins/config/claude-for-legal/ip-legal/CLAUDE.md`.

If that file still contains `[PLACEHOLDER]`, the skill tells Claude to note that the profile isn't configured, explain that the profile is how it tailors posture, jurisdictions and approval chain, and offer two choices. The first is to configure the profile with an interview that the skill describes as taking 2 minutes:

```
/ip-legal:cold-start-interview
```

The triage is then tailored to her practice. The second is to say "provisional". That runs the triage against generic defaults, with the output tagged, so she can see what it does before committing.